**`client.async()` and what `autoPager()` returns there (Anthropic Java SDK)**

`client.async()` selects the asynchronous client of the Anthropic Java SDK. Listing Claude API message batches through it produces a `CompletableFuture<BatchListPageAsync>`. On that page type, `autoPager()`, the method that iterates across all pages, returns a `com.anthropic.core.http.AsyncStreamResponse`. Items are consumed by passing a callback to `subscribe` inside `thenAccept`.

```java
import com.anthropic.models.messages.batches.BatchListPageAsync;
import java.util.concurrent.CompletableFuture;

CompletableFuture<BatchListPageAsync> pageFuture = client.async().messages().batches().list();

pageFuture.thenAccept(page -> page.autoPager().subscribe(batch -> {
    System.out.println(batch);
}));
```